# Briefing: Status and Adaptability of the Claude Customer Support Agent Quickstart

**What it is.** The Claude Customer Support Agent is a customer support chat interface in the anthropics/claude-quickstarts GitHub repository. Claude powers the chat, and Amazon Bedrock Knowledge Bases supply retrieved context.

**Its status.** The project's README calls it a prototype provided on an "as-is" basis and says it is not intended for production use. The README lists these terms for anyone who uses it:

- The software comes in pre-release, beta or trial form and may contain bugs, errors or inconsistencies.
- It may not be suitable for production or mission-critical environments.
- The developers are not responsible for issues, data loss or damages resulting from its use.
- No warranties or guarantees of any kind are provided, expressed or implied.
- Support may be limited or unavailable, and use is at one's own risk.

The README also encourages users to report issues or give feedback.

**What a team can change.** The interface uses shadcn/ui components, and each kind of change has a location:

- UI components are modified in the `components/ui` directory.
- The theme is adjusted in `app/globals.css`.
- Layout and functionality are customized in the individual component files.
- Theme colors and styles are edited in `styles/themes.js`.

**How themes are organized.** The file `styles/themes.js` exports an object named `themes`. The `neutral` theme shows the shape, with separate color sets for light and dark modes:

```javascript
// styles/themes.js
export const themes = {
  neutral: {
    light: {
      // Light mode colors for neutral theme
    },
    dark: {
      // Dark mode colors for neutral theme
    }
  },
  // Add more themes here
};
```

A team can add new themes or modify existing ones by adjusting the color values in that file.